**Q: I built a custom role in Claude Enterprise that turns off Cowork and limits connectors, but some people still have everything. What did I get wrong?**

Check whether those members are actually set to the Custom role. In Claude Enterprise, custom role settings for capabilities, model access, connector permissions and admin permissions take effect only for members whose role is Custom. Anyone on a built-in role keeps every surface, model and connector enabled organization-wide. Set their role to Custom either by hand or through your identity provider (IdP) role mapping. If they're already on Custom, check their other groups, because a member's permissions are the union of all their groups' roles.